Most published apps wait at **In review** before any Claude user can sign in, unless Anthropic approves them at once. Skipping that wait depends on either the audience or the billing arrangement. When only members of your own Claude Console organization will sign in, no review is needed to go live. When Anthropic invoices your organization, publishing makes the app live immediately. These are the organization-only and invoiced billing cases of Sign in with Claude (beta).